**Design note: what goes and what stays when something is removed from a Claude profile**

A Claude profile is the page tied to an account's public username, where the owner shares artifacts. The feature is in beta on Ultra plans. Removal happens at several levels, and each has different effects.

*The artifact's place on the profile.* Selecting "Remove from profile" in the artifact's three-dot menu on your profile takes it off the page. The artifact's link keeps working. To stop the link, you also have to make the artifact private.

*Copies made by other people.* An artifact becomes public when you add it, even on a private profile. From then on, others can open it, make a copy, and put that copy on their own profiles, and the copy may say it's based on yours. Those copies may remain after you remove the original or switch your profile to private.

*The username.* Anthropic may change, remove, or reassign a username, change or remove parts of a profile, or turn the profile off. The two main username actions have different results. When Anthropic changes the username, links containing the old one stop working and don't forward to the new one, so you need to use your new profile link. When Anthropic removes the username, the profile turns private and its name, bio, links, and collections are removed. Any photo you added stays on your account.

*The account.* Deleting your Claude account removes your profile along with it.